**Q: Am I right that the policy sweep in Anthropic's ai-governance-legal plugin only looks at impact assessments?**

No. In sweep mode, the `policy-monitor` skill of the ai-governance-legal plugin (GitHub repository anthropics/claude-for-legal) tells Claude to read four kinds of saved output. It is looking for drift, meaning places where the company's AI policy no longer matches approved practice. The four kinds are:

- AI Impact Assessments (AIAs)
- triage results with CONDITIONAL or APPROVED outcomes
- vendor AI reviews that were signed or approved
- updates to the use case registry, the list of approved, conditional and never use cases

Sweep mode runs when the skill is invoked with no argument or with `--sweep`:

```
/ai-governance-legal:policy-monitor
```